**Async tools and the 400 error for a removed definition**

Async tools, a Claude Messages API feature, let an application answer a slow tool call with a `tool_result` block whose `status` is `"running"` and supply the outcome later. Using the feature commits you to the tool's definition for the rest of that conversation. Every later request has to include the definition in `tools`, both while the call runs and after its final result has gone out. A request that omits it returns a 400 error.